**Q: I was going to put all my UI guidance, like which card should close a turn, into the tool descriptions. Is that how the commerce-agents reference does it?**

Not all of it. The commerce-ui-tools skill in the commerce-builder plugin (anthropics/commerce-agents) splits that guidance across two places. Composition rules are static prompt material. These cover which component ends a turn, that text carries the reasoning, and that cards carry the data. The tool description holds something narrower: the component's when-to-use line, since each component is a tool the model calls. So a rule about which card closes a turn belongs in the static prompt, and a line about when to use one particular component belongs in its tool description. The skill points to commerce-architecture's layer table for this placement.